AI Fluency, as Claude Academy describes it, involves developing four kinds of things: practical skills, knowledge, insights and values. What they have in common is their purpose, which is to help a person interact with AI systems. The description appears in the lesson "Why do we need AI Fluency?", part of the course "AI Fluency: Framework & Foundations".